HTTP 529 from Claude Opus 5.6 or Claude Sonnet 5.6 carries an extra possible meaning on Amazon Bedrock and Vertex AI: the organization has run through its share of time for compiling JSON output schemas. The Claude API reports the same condition as a 429. On Bedrock and Vertex AI the error is more likely even when only one schema is in use, so the remedy there is to send requests more slowly.